**Q: What scopes do I ask for to manage a Zoom user's assistants and schedulers? And is removing all of them a different scope from removing one?**

Removing one and removing all share a scope. The granular OAuth scopes reference in the partner-built Zoom plugin (anthropics/knowledge-work-plugins) lists these for Zoom Users endpoints. Assistants are added with `user:write:assistant` and listed with `user:read:list_assistants`, and both "Delete a user assistant" and "Delete user assistants" use `user:delete:assistant`. Schedulers are listed with `user:read:list_schedulers`, and both "Delete a scheduler" and "Delete user schedulers" use `user:delete:scheduler`. Each of these five scopes comes in three variants: unsuffixed, `:admin` and `:master`, as in `user:delete:assistant:master`.